Black padding is the recommended fix when a device's display is too small for computer use at 1024x768. On a mobile device or any other lower-resolution screen, the padding is added around the display area until the total reaches that size, known as XGA. The recommendation is aimed at developers who build computer use themselves, and it appears in the README of the Anthropic Computer Use Demo in the anthropics/claude-quickstarts repository.